Marking a still-queued event as seen during a Claude Managed Agents reconnect would backfire: the live stream sends that event after it is processed, and ID-based deduplication would then keep it from the handler. So the loop over history skips queued events before touching the set of seen IDs:

```ts
const seenEventIds = new Set<string>()

for await (const event of client.beta.sessions.events.list(session.id)) {
  if (!event.processed_at) continue
  seenEventIds.add(event.id)
  handle(event)
}
```

In this TypeScript code, `handle` is your own function, and the test for "still queued" is a missing `processed_at` timestamp.